Combining several existing MegaScenes videos into one file is the task handled by a Claude marketplace plugin called Video Merger. Between 2 and 10 videos can go into a merge, and they must already be in the user's MegaScenes library. The output format is MP4. Someone with four library videos, for instance, could choose their sequence, trim the second one, leave the other three untrimmed, and have Video Merger produce one MP4 from them.